**How long should my pipeline wait for a plugin's content scan, and how do I know it finished?**

Poll the version. With the Claude Enterprise Plugins API, read:

```
GET /v1/organizations/plugins/{plugin_id}/versions/{version}
```

The `content_scan` field holds the result of the organization's content scan. A `null` value means the version was not scanned, so there is nothing to wait for. Otherwise, repeat the request every 30 seconds until `content_scan.status` shows something other than `processing`.

Most scans are done in about 1–2 minutes. The API imposes no time limit on them, though, so your loop needs a cutoff of its own, such as 15 minutes, after which it stops polling.